A beekeeping advisor app keeps season-long chats about each hive. When the Claude API answers 400 because earlier `thinking` blocks no longer match the edited history, the server removes those blocks from the outgoing request, retries and succeeds. The stored transcript is left alone, so the keeper's next message brings the same 400, and so does every message after it.

This is preserved thinking's prefix check at work: a replayed `thinking` block is tested for whether the conversation before it is unchanged. Because the removal lived only in the retry, each new turn sends the refused blocks again, and the failure repeats for the rest of the conversation. Stripping recovers a conversation only when it is deterministic and recorded. Save the fact of the strip with the conversation, and build every later request so that the same blocks stay out.